**Claude described the contract changes it recommends but didn't mark them in the file. Does that mean it can't do real redlines?**

It can, and the fix is a more explicit request. When Claude summarizes its edits and leaves the document unmarked, ask for the deliverable by name: "a redlined Word document with tracked changes and margin comments." A redlined document is one where the proposed deletions and insertions appear in the contract text itself. Claude can write a script that inserts the tracked changes and comments into the file, which gives you an editable contract showing the exact language changes in place of a description of them.